**Which financial services add-on fits your desk? A decision guide for Cowork**

Anthropic's open-source financial services plugins for Cowork, a mode of the Claude Desktop app, come as one core plugin and three add-ons. One choice is already made for you. After the marketplace (the GitHub repository added as a plugin source) is in place, everyone installs the financial analysis core first, because the add-ons use its shared tools and data connectors. The remaining question is which add-ons suit your work.

**Do you prepare sale materials or model mergers?** Choose investment banking. It drafts confidential information memorandums (CIMs), teasers, and process letters. It also builds buyer lists, runs merger models, and creates strip profiles.

**Do you publish research on companies you cover?** Choose equity research. Earnings updates and initiating coverage reports are its written products, and it also tracks catalysts and screens for new ideas.

**Do you find deals and oversee portfolio companies?** Choose private equity. It sources and screens deals, runs due diligence checklists, drafts investment committee (IC) memos, and monitors the key performance indicators (KPIs) of portfolio companies.

Two of these plugins screen, but they screen for different things. Equity research looks for new ideas, while private equity evaluates deals. Two of them also draft deal documents, so check the document type: a CIM or teaser points to investment banking, and an IC memo points to private equity.

The add-ons are not a pick-one list. After the core, install any additional plugins that match your workflow needs. Whichever you choose, a qualified professional should always review AI-generated financial analysis before it informs a decision.